A link, with no quotation and no embedded copy, is all that a custom hillclimb results page offers for a held-out case's transcript, artifact or judge explanation. Such pages supplement `report.html` while a Claude app is improved in rounds against an eval, and the session proposing the changes leaves those test-split files unopened. Where transcript lines do appear on the page, they are lines that a round's change description, `change.md`, has quoted already.